A tax adviser may have a question about VAT, stamp duty, or R&D relief, or one about payroll and NIC, self-assessment, or tax procedure. Income tax, corporation tax, CGT, and IHT raise questions too. All of these topics, and any other tax, accounting-compliance, or HMRC-related question, can be put to Revax, as the assistant's listing in the Claude marketplace states.